`ELEVENLABS_API_KEY` and `ANTHROPIC_API_KEY` are the two credentials that the Claude Cookbook notebook "Low latency voice assistant with ElevenLabs" requires, one for ElevenLabs speech and one for Claude. You supply them by copying `.env.example` to `.env` in the notebook's directory and entering your actual keys. The Python code then calls `load_dotenv()` from `dotenv` to load that file into the environment and reads each value with `os.getenv`:

```python
import os
from dotenv import load_dotenv

load_dotenv()
ELEVENLABS_API_KEY = os.getenv("ELEVENLABS_API_KEY")
ANTHROPIC_API_KEY = os.getenv("ANTHROPIC_API_KEY")
```